A specific question that someone can answer is a better result than a nonconformance report that would fail an audit. When no requirement can be cited, declining to record a nonconformance against nothing and blocking the report is therefore counted as normal operation rather than as failure. Anthropic's Claude for Manufacturing plugin takes this stance in its ncr-writeup skill, which describes that refusal as the one thing the skill exists to do.